A bicycle retailer wants twelve suppliers' price lists checked against its inventory export. The developer drafts a tool input full of nested job objects with IDs, priorities and dependency lists, and the design keeps growing.

The `Workflow` tool in Anthropic's orchestration mode example for the Claude API (Python) accepts a single required field, an array of strings:

```python
"input_schema": {
    "type": "object",
    "properties": {
        "subtasks": {
            "type": "array",
            "items": {"type": "string"},
            "description": "Independent subtask prompts to run as parallel agents",
        }
    },
    "required": ["subtasks"],
},
```

Every string is a prompt for one agent. The agents run in parallel and their results are collected afterward. Dependency fields are unnecessary because the subtasks are meant to be independent, so "compare one supplier's list with the export" fits well. A single request can spawn many subagent conversations and multiply token usage, so the retailer should reserve this for work that justifies the cost.